# Questions and answers: interrupted streams in Claude Code

**What does `Socket is closed` mean?**
The connection closed while a streamed response was still coming in. The most frequent culprit is a corporate proxy on Windows dropping a tunnel it had already established. Claude Code retries, keeps Claude's output so far, or ends the turn, depending on how much of the response had arrived.

**How can I tell what happened to a stream that failed?**
When a non-streaming retry ends in `API returned an empty or malformed response`, the message includes the failed streaming request's id and the failure behind the retry. If a stream had opened, it adds the number of stream events received and, when there were any, how long the stream had been silent. Its `Response:` clause describes the retry's reply: content type, kind of body, byte size, presence of an Anthropic request id, and any recognizable server or intermediary header such as `cf-ray` or `via`. These details were absent before v2.1.234.

**Which details point to an intermediary?**
An HTML body, a missing Anthropic request id, or a server name like `nginx` or `cloudflare` shows that another system replied instead of the API. With an LLM gateway, send a direct request along the route and fix the hop at fault. On guest Wi-Fi or another network with a sign-in page, sign in through a browser and retry.

**Can I stop Claude Code from retrying without streaming?**
Yes. If the non-streaming route is the only broken path through your gateway, set `CLAUDE_CODE_DISABLE_NONSTREAMING_FALLBACK=1`. A `404` from the streaming endpoint itself is the exception, and it still triggers the fallback.